A shell environment can hand down its own `which` alias or function, and it can export functions named `which` or `unsetenv`. To make `which` mean the system command or the zsh builtin, Claude Code 2.1.314 (October 30, 2026) removed the inherited alias or function and kept those exported functions from reaching commands. The change was made to the shell used by the Bash tool.